For the command channel, a Zoom Video SDK application on Linux receives two kinds of event: the result of connecting, and incoming commands. The connection result is a `bool isSuccess` passed to `onCommandChannelConnectResult`. A command is a `const zchar_t* strCmd`, passed with its `IZoomVideoSDKUser* sender` to `onCommandReceived`. Both methods are part of `IZoomVideoSDKDelegate`, the SDK's callback interface, as the Zoom plugin's Linux API reference in anthropics/knowledge-work-plugins declares it.

```cpp
virtual void onCommandChannelConnectResult(bool isSuccess) = 0;
virtual void onCommandReceived(IZoomVideoSDKUser* sender, const zchar_t* strCmd) = 0;
```